Inference hooks store little about the traffic that they pass to a Claude Enterprise organization's AI security server. The system retains the hook configuration plus metadata on hook activity, for example verdicts, timestamps and request identifiers, and it keeps no copy of its own of prompt or response content. Product storage is a separate matter: the Claude product in use saves prompts and responses under its own data retention rules, with hooks on or off. On claude.ai, for instance, a message blocked by a hook stays in the conversation.